**Keeping the tool runner while moving compaction to the server**

A developer need not give up the SDK tool runner to compact a growing conversation in Python, C#, Go, Java or PHP. These Claude API runners lack the beta client-side `compaction_control` setting (Python's as of v1.0), yet they cooperate with compaction that happens server-side at a token threshold. To get it, pass the edit named `compact_20260112` in the request's `context_management` parameter.